Although the Field monitor agent for Claude Managed Agents declares a Notion MCP server in its `agent.md` frontmatter, the quickstart's "Weekly field digest" deployment lists no vault IDs as shipped. The deployment YAML does include the field for them, set to an empty list: `vault_ids: []`.

```yaml
# agent.md frontmatter
mcp_servers:
  - name: notion
    type: url
    url: https://mcp.notion.com/mcp
```

```yaml
# deployment file
vault_ids: []
```